When the snow melts, a ski school's booking assistant still holds notes about last winter's lesson slots and instructor rosters. The developer wants a clean start each season and searches for an Anthropic setting that controls how long Claude's saved notes last.

For the Claude memory tool, that decision belongs to the developer. Memory storage is client-side: Claude requests operations on files under `/memories`, and the ski school's application stores the data on its own infrastructure. Data retention for those files is therefore under the developer's control, and clearing last season's notes means removing them from the school's own store.

The memory tool is also eligible for ZDR (zero data retention), with one exception to keep in view: restrictions apply to Covered Models. Eligibility should not be assumed to be unrestricted for a model in that group.